**Where files collect, and what each thread knows at the start**

A user looking for the files they added to a project, along with the files Claude generated while working, will find both gathered in Context, in the beta new version of Claude projects. In that version the work is split into threads. The project's instructions reach all of them from the beginning, while the project's files, repositories, and memory are additionally present at the start of threads that run in the cloud.